An account executive who is used to chatting with one assistant now faces several AI helpers at work and can't keep track of which does what. Anthropic's article on how Slack builds human-agent teams acknowledges that a fleet of specialized Claude agents can feel disorienting if the mental model is a one-on-one chatbot. Slack Chief Product Officer Jaime DeLanghe takes a social rather than technical approach: "I like to think that agents are kind of like coworkers." Human teammates have roles and responsibilities, so each agent should likewise have clear goals and focus areas. She also warns that when an agent's value feels mandated, instead of clearly felt and understood by the people using it, "it's really hard to remember what the thing is for." The executive's team could give each agent a stated role.